**Worked example: reading four assistant messages from a Compliance API local session**

Suppose a call to GET `/v1/compliance/apps/sessions/local/{local_session_id}/messages` returns these entries in `data`, trimmed to three fields. The `provenance` field states where each turn's content came from.

```json
[
  {"role": "assistant",
   "content": [{"type": "text", "text": "Here is the outline.", "truncated": false}],
   "provenance": {"type": "client_asserted"}},
  {"role": "assistant", "content": [],
   "provenance": {"type": "content_unavailable", "reason": "oversize"}},
  {"role": "assistant", "content": [],
   "provenance": {"type": "content_unavailable", "reason": "client_aborted"}},
  {"role": "assistant", "content": [],
   "provenance": {"type": "content_unavailable", "reason": "not_yet_available"}}
]
```

The first message has text, yet its authorship is unverified. `client_asserted` means that the client supplied this assistant content as conversation history, so the text shows what the model received. The type never appears on user-role messages, and it can come from normal request or client processing, so it is not evidence of client modification on its own.

The second message is empty because of size. Even after per-block truncation, it exceeded the server's per-message size bound.

For the third, the client closed the connection or cancelled before the response completed, and the response was not captured. Someone may have seen partial output streaming, but the transcript does not include it. The `client_aborted` reason is limited to assistant-role turns.

The fourth turn is less than about four hours old, and storage did not return its content, perhaps because it has not arrived. A later read may bring the content or another reason, with no guarantee of arrival. If the turn is still missing after about four hours, it reads `not_captured`.